# Resuming a subagent in the Claude Agent SDK

In the Claude Agent SDK, for both Python and TypeScript, a subagent is a separate agent instance that handles a subtask and returns only its final message to the parent. The files it read and the tool results it gathered stay inside its own conversation. Resuming gives an application a way back to that material: the subagent picks up where it stopped instead of beginning again, and it keeps its whole history of tool calls, results and reasoning. A follow-up question that depends on the first analysis can therefore go to the agent that performed it.

Two identifiers make a resume possible. The session ID names the session in which the subagent ran. The agent ID names the subagent, and it arrives when the subagent completes, in a text block of the Agent tool result of the form `agentId: <id>`. The built-in `Explore` and `Plan` agents can omit that ID, so work that may be resumed belongs with a custom agent or with the built-in `general-purpose` subagent.

The procedure has three steps:

1. During the first query, take `session_id` from the streamed messages.
2. Parse `agentId` out of the Agent tool result text.
3. Run a second query with the session ID in the `resume` option and the agent ID written into the prompt. The option is `resume: sessionId` in TypeScript and `resume=session_id` in Python's `ClaudeAgentOptions`.

The third step needs both values. By default every `query()` call opens a new session, and the subagent's transcript is reachable only when the same session is resumed.